`/ship` in Claude Code has Claude review your change and then act on the findings and on reviewers' comments. To see either before Claude acts, send a message like this while the review is still running:

```text
From now on, don't push code changes or reply to reviewers without asking me first. Show me the review findings and wait.
```

Claude Code doesn't enforce this message. It is a request to Claude.